An agent defined in a repository file like `./agents/summarizer.md` still has to be referred to by ID when `ant beta:sessions create` starts a Claude Managed Agents session. To find that ID, open `claude-lock.json`, look under `resources` for the entry bearing the file's name, and read its `id`. Environments and other resources kept as files are found the same way. The IDs are there after running `ant apply`, the `ant` CLI command for managing these resources as files under version control.